A saved OpenAI transcript may store some turns as plain strings and others as lists of text parts. Claude's OpenAI SDK compatibility layer handles both styles for the `user`, `assistant` and `tool` roles, whereas a `function` message should hold a string. If the assistant turns also contain an `audio` field, a `refusal` field or `refusal` parts, the layer ignores them. The text itself passes through in each message's `content` field.